**Porting my proxied Claude script from Bun to Deno: what changes?**

*On Bun I had `fetchOptions: { proxy: "http://localhost:8888" }` and that was it. What's the Deno equivalent?*

Deno needs one more step. Proxy options in the Anthropic TypeScript SDK are runtime-specific, and the `proxy` string is the Bun form. On Deno, create an HTTP client that holds the proxy URL with `Deno.createHttpClient`, then pass it under the `client` key of `fetchOptions`. Import the SDK from `npm:@anthropic-ai/sdk`:

```typescript
import Anthropic from "npm:@anthropic-ai/sdk";

const httpClient = Deno.createHttpClient({ proxy: { url: "http://localhost:8888" } });
const client = new Anthropic({
  fetchOptions: {
    client: httpClient
  }
});
```

Here `proxy` is an object with a `url` field, and it belongs to `Deno.createHttpClient`. The SDK supports Deno v1.28.0 or higher.